With two spare afternoons a month from his employer, Callum wants to write code for a Model Context Protocol (MCP) SDK. His instinct is to build a sizeable feature quietly and present it finished. The MCP project suggests a different order. Callum looks for an issue labeled `good first issue` or `help wanted`, or opens a new one, and asks to be assigned if the repository's contributing guide requires it. For anything larger than a small bug fix, he agrees on the approach in the issue before writing code, so his feature idea starts as a discussion. To judge how long a new issue may wait, he checks the SDK list, which shows each SDK's tier; the tier sets that SDK's issue triage times. Inspector and the reference servers are an exception, since they accept issues only.